# Decision guide: how much web access to remove in Claude Desktop on 3P

Claude Desktop on third-party (3P) offers administrators several ways to edit `disabledBuiltinTools`, the list of built-in tools that the app removes. The choice follows from how narrow the removal should be.

**Web Search should go, and you'd rather not write JSON.** Turn off the **Web search** switch on the **Capabilities** page, which puts `WebSearch` into `disabledBuiltinTools` for you. The switch is in the Enterprise Admin Console, and in the in-app configuration window from Claude Desktop 20.10192.0.

**A web tool should go from one part of the app.** On Claude Desktop 19.9903.0 or later, write the entry as an object whose `surfaces` names `"claude"` for the Claude tab or `"code"` for Code sessions. This list keeps Web Search in Code and drops it from the Claude tab:

```json
[{ "tool": "WebSearch", "surfaces": ["claude"] }, "mcp__none__none"]
```

The in-app configuration window does the same without JSON. Under **Disabled built-in tools**, the `WebSearch` or `WebFetch` row has a menu with **Everywhere**, **Claude only** and **Code only**, and the window adds the placeholder `mcp__none__none` where the list needs it.

**Only one site should be off limits to Web Fetch.** List `"WebFetch(domain:example.com)"` together with `"WebFetch(domain:*.example.com)"`, since the first doesn't cover subdomains. The block holds in Code sessions, and from Claude Desktop 20.24353.0 in the Claude tab as well. Web Search and a task's shell commands aren't affected. No menu handles this case: the tool picker doesn't take a site, and picking `WebFetch` there removes the tool for all sites. Import the whole configuration as JSON in the window or the console. A console import overwrites the configuration, so build it from the current one.